**Q: If I use computer use through the Messages API, how does Claude log in to my machine? Do I give Anthropic a remote desktop address?**

You don't, because through the API Claude never connects to the desktop. All that Claude produces is a response containing tool calls, such as a request for a screenshot, a click or some text to type. Your own program, the one that calls the Messages API, carries out each of those actions on the desktop and sends the result back to Claude. Claude asks for actions and your code performs them, so the connection to the desktop belongs to your program.